# Decision guide: exact subjects or an organization-wide check for Claude Tag tokens

Any system that accepts Claude Tag identity tokens through Federated agent access has to decide whose tokens to admit. Skipping the decision is unsafe. All Claude Tag organizations share one issuer, and all of their AWS tokens share one audience, so a token can pass signature, issuer, audience and expiry checks while belonging to someone else. The organization appears only in `sub` (the subject, which names one agent) and in `tenant`. Each verifier, trust policy and attribute condition must test it.

## Option 1: pin exact subjects

List the full subjects of your own agents and refuse the rest. This is the strongest form, and the one to use whenever the use case allows. It brings these duties:

- Confirm that a subject learned from a token or log starts with your **Subject prefix** before listing it.
- Put the **Control subject**, the reserved test agent used by the console's connection check, on a gateway's list.
- Edit the rule after a Slack channel is deleted and recreated, since the new agent has a new ID, and when an ID changes because a channel starts or stops being shared with another workspace in your Enterprise Grid.
- Look up code channels separately. A code channel, dedicated to one piece of work, may not use the subject of the channel it was started in, so check its own page or your logs.

A pinned subject does not always mean one channel. Some agents are shared, and a rule on their subject accepts the other channels' tokens. The console says "Roles that trust this sub value are open to other channels too", but tokens and logs give no such notice.

## Option 2: require your organization

When a list isn't practical, require `sub` to start with your Subject prefix, `/agent/` included, or pin `iss` with `tenant`. This minimum admits every agent in your organization, including those in channels created later.